**Odd one. A teammate archived a vault this morning. The long job that started yesterday is still going, but every new session for that user fails. Bug in Claude Managed Agents?**

That is the intended behavior. Once a vault (one end user's collection of credentials) is archived in Claude Managed Agents, which is in beta, running sessions continue and future sessions that reference the vault fail. Your new sessions most likely still list the archived ID in `vault_ids`:

```python
session = client.beta.sessions.create(
    agent=agent.id,
    environment_id=environment.id,
    vault_ids=[vault.id],
)
```

In this Python SDK call, point `vault_ids` at an active vault. Keep an eye on yesterday's job too. Archiving cascades to the vault's credentials and purges their secrets, and credentials are re-resolved periodically, so the archival takes effect in a running session without a restart.